A product manager for a sales tool is listing every place in Zoom where her team's app could appear. She has meetings, webinars and the Home tab, and asks whether phone calls and chat count too.

They do. The zoom-apps-sdk skill in the partner-built Zoom plugin (in Anthropic's knowledge-work-plugins repository) lists running contexts, the values of `configResponse.runningContext` that tell a Zoom Apps SDK app which surface it is on. Besides `inMeeting`, `inMainClient` and `inWebinar`, there are five more.

`inPhone` is Zoom Phone, for a phone call app, and `inChat` is the Team Chat sidebar. `inImmersive` belongs to the Layers API and means full-screen custom rendering. `inCamera` is camera mode, a virtual camera overlay. `inCollaborate` is Collaborate mode, a shared state context. Her list therefore has eight entries.